Each accessibility issue found in an audit is recorded with its WCAG criterion, severity and recommended fix, in a table under Perceivable, Operable, Understandable or Robust. The four tables share one header:

```markdown
| # | Issue | WCAG Criterion | Severity | Recommendation |
```

Above them, a summary totals the issues and splits them into Critical, Major and Minor. This Markdown report layout is the output template of accessibility-review, a skill of the Design plugin in Anthropic's knowledge-work-plugins repository.